A hotel chain's concierge bot calls a hosted reservations server that has a public address, and all it needs from that server is tools. A second team wants a back-office bot that reads policy documents from a server running on the staff's own machines. Should both be wired up the same way?

They should not. For the concierge bot, the fit is the `mcp_servers` parameter of the Messages API, known as the MCP connector (beta). It suits Model Context Protocol (MCP) servers that are remote and reachable by URL when tool support is the only requirement, and no MCP client has to be written.

The back-office bot calls for the Anthropic SDK's client-side MCP helpers, which convert MCP types to Claude API types while the app holds the connection. Choose them for local servers, MCP prompts, MCP resources, or more control over the connection with the base SDK.